Quarters instead of years is the timescale that Anthropic gives for modernizing a COBOL codebase with the help of AI. The reasoning behind the claim is economic: for a long time, understanding legacy code cost more than rewriting it, and that imbalance kept modernization projects stalled. In Anthropic's view AI reverses the imbalance. The company makes this case in its article titled "COBOL Modernization with AI: Breaking the Cost Barrier."